**`Workspace not trusted` in an already trusted Windows directory (before Claude Code v2.1.286)**

The `Workspace not trusted` error normally means a Claude Code background session was started in a directory you haven't trusted. On Windows, before v2.1.286, it could also appear in a directory you had already trusted. That happened when the directory's trust record had been saved with the path in a different letter case. Update to v2.1.286 or later to fix it.